**Q: I'm pretty new to Claude Code. When I type `@` and a filename, can I have Claude just be told where the file is, rather than getting everything inside it?**

Yes. Claude Code 2.1.299 added an environment variable for this, `CLAUDE_CODE_DISABLE_FILE_MENTIONS`. An `@` file mention is the reference you make by typing `@` and a file in your prompt. With the variable in effect, Claude receives the paths of the files you mentioned and not their contents. The files remain reachable, because Claude can read those paths with its file tools.